**I'm new to this. I've built a plugin folder on my laptop, and I'd love to see it running in claude.ai and Cowork before anyone else does. How do I get it in there?**

Upload it to your own account as a zip file. The same upload is how you test a plugin, the folder of skills, connectors, commands, and agents, for both claude.ai and Cowork:

1. Zip the plugin folder.
2. In claude.ai, go to your plugins page at https://claude.ai/customize/plugins/yours.
3. Select **Add > Upload plugin**.
4. Select the zip.

The plugin then appears on your own account, ready for you to check each component. One thing to look for before you zip: a top-level `bin/` directory stops claude.ai and Cowork from installing the plugin at all.